Whoever edits the hotel chain's concierge agent is supposed to remember to rerun the test conversations afterwards. People forget, so the developer wants the tests to start by themselves whenever a new revision goes out on Claude Managed Agents.

Agent webhooks provide the trigger. There are four types: `agent.created`, `agent.updated`, `agent.archived` and `agent.deleted`. Anthropic POSTs each to the HTTPS endpoints subscribed to it, and subscriptions are managed in the Console under Manage -> Webhooks.

`agent.updated` matches the goal because it fires only when a new agent version is published. An update that does not create a new version sends nothing, so the event works as a release signal and cannot serve as a log of every edit. On receipt, the handler fetches the agent for its current state and starts the tests. `agent.deleted` is different: the deletion is permanent, nothing remains to fetch, and the event is final.